**Q: Same metric, two periods, but `present_metrics` in commerce-agents can only show one. Why, and what's the workaround?**

The merchant agent's `performance-insights` skill in Anthropic's anthropics/commerce-agents repository describes this limit of `present_metrics`, the tool that shows figures to the operator. Series that came back under different names can both go in. Series that differ only by period share a name, and only the last one read can be shown. The skill's procedure is to query the current period last, present that series, and give the figures for the comparable (the series being compared against) in the text, along with their period.